**Q: I'm new to Claude Console administration. What's the downside of enabling "Allow API keys to perform sensitive actions"? It would make my scripts simpler.**

The downside shows up when a key leaks. With that setting on, whoever finds a leaked API key can perform sensitive actions in the Admin API, just as your scripts can. Those are the requests that change who has access, weaken the organization's protections, or move its data, such as inviting people, changing roles, or replacing the IP allowlist.

By default, API keys can't make these requests, and you send them with an `org:admin` access token, whose short life limits the damage of a leak. The exception exists for tools that can't send a token and for automated jobs that manage admins.